**Worked example: checking codes before claim submission**

A billing specialist on a revenue cycle team has Claude connected to ICD-10 Codes, the connector for the 2026 ICD-10-CM diagnosis and ICD-10-PCS procedure code sets. The goal is to validate codes before claims go out, in order to reduce denials.

**Step 1: confirm the fiscal year.** The connector serves the FY 2026 release, which took effect on October 1, 2025 and covers patient encounters and discharges through September 30, 2026. The specialist checks that the encounter dates fall in that window. The year matters because FY 2026 brought over 550 diagnosis code changes, made up of 487 additions, 28 deletions and 38 revisions.

**Step 2: validate a diagnosis.** The specialist asks: "Is E11.9 valid for HIPAA transactions? What's the full description?" The first question matches the `validate_code` tool, which checks whether a code exists in the database, confirms its validity for HIPAA-covered transactions, and distinguishes billable codes from category headers.

**Step 3: read the details.** The second question matches `lookup_code`, the tool for cases where the exact code is already known. It returns short and long descriptions along with HIPAA transaction validity status, and it works for procedure codes such as "0DTJ4ZZ" as well as diagnosis codes such as "E11.65".

**Step 4: handle a short code.** Another claim lists "E11.3". That is a category header, an organizational grouping that is not valid for billing even though its length fits the 3 to 7 alphanumeric characters of an ICD-10-CM code. The specialist holds the claim until a fully specified code with maximum detail is selected, since only such codes are HIPAA-compliant.